**Q: If I had to sort every tool available through the Claude API into buckets, what's the most useful dividing line?**

Sort them by where the code runs, since that is the primary difference in Claude's tool use (function calling). Client tools execute inside your application. Server tools execute on Anthropic's infrastructure.

That split tells you what work falls to you. With a client tool, such as a `get_weather` function you wrote, Claude returns a `tool_use` block, your code performs the operation, and you send back a `tool_result`. With a server tool, such as `web_search`, you see the results directly without handling execution. One exception applies: that direct handling doesn't hold when Claude calls the server tool in the same group of parallel tool calls as one of your client tools.